**Q: What calls does the Zoom Scheduler API give me for working with availability?**

The availability tag has five operations, as listed in the Scheduler endpoint inventory of the partner-built Zoom plugin for Claude. Two work on the collection path and three on a single record identified by `availabilityId`. Each line shows the method, the path and the operation ID:

```
GET    /scheduler/availability                    list_availability
POST   /scheduler/availability                    insert_availability
GET    /scheduler/availability/{availabilityId}   get_availability
PATCH  /scheduler/availability/{availabilityId}   patch_availability
DELETE /scheduler/availability/{availabilityId}   delete_availability
```

Use the collection path to list or insert availability, and the path with the ID to get, patch or delete one entry. All five paths sit under the base URL `https://api.zoom.us/v2`.